`/compact`, auto-compact and `/rewind` became faster in Claude Code 2.1.341, because each began writing its summary directly instead of producing a draft first. The agents view was improved in that release too: while the view is open, agents that have finished usually stay ready for up to 4 hours, where the earlier limit was one hour.